**`TODO(human)` in Claude Code's Learning output style**

`TODO(human)` is the comment that Claude places in a file to mark where you should write code when Claude Code's built-in Learning output style is active. Along with the marker, Claude sends a request headed "Learn by Doing" with three parts: Context describes what is already built, Your Task says what to write, and Guidance lists what to weigh. Claude then stops and waits. Once you have written the code at the comment and told Claude that you are done, it replies with one `Insight` about your code and resumes the task.